**Case study: cutting cost when the thing being tuned is a generated wiki**

A team runs a question-answering app on the Claude API. A model first builds an internal wiki, and a second call answers questions from it. The team has an eval that scores the answers, and it wants lower cost at equal or better quality.

Their first job is a noise bar, a single number answering "how big must a delta be to be believed?" They get it before round 1 by rerunning the unchanged config several times. A fixed prompt would need nothing more. The wiki, however, is a stochastic generation that can come out differently on each build, so the team adds a no-change rebuild control: they rebuild with nothing altered and measure build variance before judging any edit.

The baseline repeats do a second job. Step 2 of the search is the model×effort walk, which compares combinations of model and effort level, and it opens with a round-0 diagnostic. The team reads output-token share and turns per task from the transcripts it collected while measuring the noise bar.

In round 1 an engineer proposes rewriting the wiki-building prompt and lowering effort together. The team splits the proposal, because each round moves one lever with the rest of the arm frozen. With two axes moving, nobody could attribute a win or a regression to either change.

After several rounds a candidate leads on the split labelled "test". That split chose every round's winner, which makes it a selection set whatever its label says. The team reports the number from the confirm runs it pre-registered, and it has already told stakeholders to expect shrinkage from train to holdout.